**`Path(__file__).parent` for plugin paths in the Python Agent SDK**

`Path(__file__).parent`, using `Path` from `pathlib`, gives the directory that contains the current script. Appending `"plugins"` and `"my-plugin"` with the `/` operator produces the location of a plugin stored relative to that script. The Python Claude Agent SDK receives the location as a string, so wrap it in `str()` when filling the `path` key of the `plugins` entry in `ClaudeAgentOptions`.

```python
from pathlib import Path
from claude_agent_sdk import ClaudeAgentOptions

plugin_path = Path(__file__).parent / "plugins" / "my-plugin"

options = ClaudeAgentOptions(
    plugins=[{"type": "local", "path": str(plugin_path)}]
)
```